Nothing changed when a craft brewery's developer edited the listening address and certificate paths for the component that forwards Claude's requests to a fermentation-tracking server.

That outcome is expected with the Anthropic Helm chart for Claude Platform MCP tunnels (research preview). Fields placed under `gateway.config.*` in `values.yaml` pass through to the proxy's configuration file, with three exceptions. The chart always sets `listen_addr`, `tls.cert_file`, and `tls.key_file` itself, so values written for them in `gateway.config` have no effect, and the brewery can delete those lines.

Other fields do reach the proxy. The commonly adjusted ones are `upstream.allowed_ips`, `log_level`, and `upstream.tls`. Note that `upstream.tls` is adjustable even though the two `tls.*` file paths are fixed. In `values.yaml` these fields sit beneath the prefix, for example `gateway.config.log_level`. The proxy configuration reference lists every field.